The `invention-intake` skill, part of the ip-legal plugin in Anthropic's claude-for-legal repository, tells Claude to put a "time-sensitive" flag at the top of its output in two cases. The first is when the screen of an invention disclosure finds a US disclosure within the past year. The second is when it finds any public disclosure and foreign rights are in scope.